**Which endpoint does the ZDR and HIPAA eligibility of search results cover?**

*I know Claude's search results feature is marked eligible for zero data retention and HIPAA readiness. Does that hold wherever I send `search_result` blocks?*

The eligibility names one applicable endpoint: `/v1/messages` with a `search_results` source. That is the Messages API, where `search_result` blocks (your own content with a source and title, supplied for Claude to cite) can go in a tool result or directly in a user message.

For that endpoint, HIPAA status is eligible, and zero data retention (ZDR) status is eligible with restrictions applying to Covered Models. Managed Agents also accepts search results in tool results on some platforms, but `/v1/messages` is the only endpoint listed for this feature's data handling status.